A backend developer at a logistics company gets her pull request approved, fixes a typo in a comment, and pushes again. Her team lead wants what still counts after such a push to depend on how big the new change really is.

Claude Approvals, in public beta for organizations on Team and Enterprise plans, decides who has to approve a pull request from rules in `.claude/approvals.yml`. It comes with a prebuilt classifier for this case, `claude/diff`. A classifier answers a question about the change, and `claude/diff` tells a rule how much the pull request changed since an approval or an earlier answer. Its answer is `trivial`, `same_intent`, or `different`.

The lead reads it in a condition under `reuse`, the setting that says what continues to count after a push. An answer that a `reuse` condition reads doesn't show under **Classifier results** in Claude's comment.